# Code Review: A Custom Tool Loop for Claude Managed Agents in Python

The submitted code drives a Claude Managed Agents session (beta, Python SDK) with custom tools, meaning tools that the client executes when an `agent.custom_tool_use` event arrives. `call_tool` is the author's own dispatcher.

```python
client.beta.sessions.events.send(session.id, events=[
    {"type": "user.message", "content": [{"type": "text", "text": "Run the tests."}]}])
with client.beta.sessions.events.stream(session.id) as stream:
    for event in stream:
        match event.type:
            case "agent.custom_tool_use":
                client.beta.sessions.events.send(session.id, events=[{
                    "type": "user.custom_tool_result",
                    "tool_use_id": event.id,  # wrong key
                    "content": [{"type": "text", "text": call_tool(event.name, event.input)}],
                }])
            case "session.status_idle":
                break
```

**Ordering.** The `user.message` is sent before the stream exists. Move the send inside the `with` block so that the stream is already open.

**Wrong ID key.** `tool_use_id` belongs to `user.tool_confirmation`. A `user.custom_tool_result` names the call with `custom_tool_use_id`. The value, `event.id`, is right.

**Permissions ignored.** Every call is executed, whatever `evaluated_permission` says. Branch on it, since running immediately is correct only for `allow`. A call marked `deny` must be skipped entirely, with no execution and no result event, since the server responds to it. A call marked `ask` needs an approval step.

**Early exit.** The loop ends on any idle status, including the one where the session is waiting for this client. Guard the case:

```python
case "session.status_idle" if event.stop_reason.type != "requires_action":
    break
```

**Remaining limits.** With those fixes the code is still a basic loop. It has no handling for a dropped stream or a process restart, and a tool error or a failed send stops it. Once approval is added, an interrupt that closes a call before the tool starts, such as during the approval prompt, will not prevent the tool from running.